# Timeline: two user messages during one long export on the Claude API

A support agent uses async tools on a Claude model that supports them. Its export job is an async call that is still running.

**10:00:00** Claude's response has `stop_reason` `tool_use` and one block:

```json
{ "type": "tool_use", "id": "toolu_02", "name": "wait", "input": { "timeout_seconds": 120 } }
```

Claude added the optional `timeout_seconds` to cap this wait. The API doesn't act on it. No `text` block came along, and text written before a `wait` call doesn't always arrive as one. A call is running and no other tool was called (a server tool call or MCP connector call with no result would count), so the application holds the wait, leaving it unanswered. A result, a user message or the time limit will end the hold, whichever is first.

**10:00:35** The user asks, "How long will this take?" The hold ends. The export continues, so the answer gains Anthropic's recommended ending after a space:

```json
{
  "type": "tool_result",
  "tool_use_id": "toolu_02",
  "content": "No news. The wait ended after 35 seconds. If a message from the user follows that you have not answered and it needs a tool call, make that call now. Otherwise write your reply in a response with no call, even if you can only say that the work is still running. Do not call wait in that response."
}
```

The user's question goes last in that message. Late results, had there been any, would precede it.

**10:02:10** In a later exchange, Claude is calling a lookup tool when the user types, "Also email me the file." No wait call exists to carry the recommended text, and a reply to a message sent now often doesn't reach the application. The request isn't urgent, so the application keeps it.

**10:02:20** Claude calls only `wait`. The application answers it and sends the kept message last.